Daniel has inherited an old script whose author left the company. Its Zoom requests all begin with one short prefix, and he has seen near-identical paths with a different prefix. He wants to know which set to build on.

In the Accounts and Conversations tags of the Zoom Revenue Accelerator API, every endpoint under the `/iq/` prefix is marked deprecated, and each has a non-deprecated counterpart under `/zra/`. The Revenue Accelerator reference in the Zoom plugin, a partner-built Claude plugin in the anthropics/knowledge-work-plugins repository, lists both sets with the older ones labelled [Deprecated]:

```
GET  /iq/conversations        ->  GET  /zra/conversations
POST /iq/files                ->  POST /zra/files
GET  /iq/settings/indicators  ->  GET  /zra/settings/indicators
```

Operation IDs can change too: `listConversationsDeprecated` corresponds to `listAllConversations`. Daniel finds each `/iq/` call in his script and looks up its `/zra/` row.